The Claude Code Analytics API is an Admin API endpoint that reports an organization's daily Claude Code usage, including sessions, lines of code added and removed, commits, pull requests, tool acceptance counts and estimated cost. One of its uses is AI tool comparison: the metrics can be exported and used to compare Claude Code with other AI coding tools such as Copilot and Cursor. The API itself tracks only Claude Code usage on the Claude API, so it provides the Claude Code side of that comparison.